**Tracing one acceptance through four organizations**

A company accepts the terms for Enterprise Frontier Safeguards (EFS, beta) in its organization on Claude Models on Google Cloud (Anthropic managed). Call that organization Main. It sits under a parent organization beside a sibling, Labs, which isn't linked to the company's Verification Portal (portal.anthropic.com) profile. A further organization, Tools, is eligible and linked to that profile.

**Day 1: the terms are accepted.**

| Organization | Compliance API |
| --- | --- |
| Main | It turns on and starts recording activity. |
| Tools | It turns on, because Tools is eligible and linked to the profile. |
| Parent | It doesn't spread here from Main. |
| Labs | It doesn't spread here from Main. |

No workspace uses EFS yet, and the acceptance has already reached Tools. In a Claude Console organization that has EFS, the company can't turn the Compliance API off itself. Workspaces configured to retain data may now keep copies of API requests and responses, and changing settings later leaves kept copies in place.

**Day 4: an Organization Admin changes three workspaces in Main.** EFS is turned on in the first, a customer-managed key is attached to the second, and Anthropic Human Review is turned off in the third, an option that acceptance made available. Each action turns on Access Transparency for that one workspace. Access Transparency records Anthropic personnel access to the data it covers, and none of the three workspaces can turn it off again. Claude Platform behaves the same way. On Claude Platform on AWS, the triggers are EFS and the customer-managed key.

**Day 30: another organization is linked to the profile.** It can get the Compliance API too, even though the link came after acceptance.